**Q: We grade answers from our Claude API app by having an LLM give each one a single overall quality score. A colleague wants to split it up. Is that worth the trouble?**

Your colleague is right. Use atomic checks: score each independent property as its own metric, for example:

```
{correct, formatted, concise}
```

Compared with one blended holistic number, separate metrics are more reproducible and easier to calibrate. They are also diagnostic. When a blended score drops, you can't tell what went wrong, while a drop in `formatted` with `correct` holding steady tells you where to look.

When the grader is an LLM judge (a model that scores outputs), prefer a separate judge call for each property over one call that rates them all.